An engineering manager at a logistics firm wants a worked example of software that reads a written feature request and builds a whole web application from it, and she wonders whether her team could adopt one directly. The GitHub repository anthropics/riv2025-long-horizon-coding-agent-demo shows such a system: an autonomous coding agent that builds full-stack web applications from GitHub issues, using AWS Bedrock AgentCore and the Claude Agent SDK.

She should treat it as a reference. The repository was built for the AWS re:Invent 2025 demo and is now archived and unmaintained, with code provided as-is. It will get no updates, bug fixes or security patches, and issues and pull requests go unreviewed. Its README tells anyone adapting it to review the IAM policies, the agent's command allowlist and the test-verification gates against their own threat model before deploying to any account holding real workloads or data.